**What a freshly installed tool skips before login**

An endpoint engineer is packaging a terminal coding assistant for a new workstation image. He is drafting proxy block rules for whatever it might contact on its own before anyone has logged in, such as version checks or add-on listings.

For the standalone Claude Code command-line tool, the managed settings that connect it to Claude for Government already address this. They turn off Claude Code's background connections before sign-in:

- release notes
- update checks
- the official plugin marketplace

The behavior comes from those managed settings, so his task is to make sure they are in place on each workstation. The same settings hold the Claude for Government gateway address, which the tool must reach over HTTPS on port 443 for sign-in, organization settings, and model inference.